**Q: I'm new to Zoom Team Chat bots. What kinds of building blocks can I put into a message card, and how are they organized?**

The message card reference in the partner-built Zoom plugin for Claude sorts the components into four categories. Each component is an object in the card's `body` array, identified by its `type` value.

- **Text:** `message`, `header` and `styled_text`.
- **Interactive:** `actions` (buttons), `dropdown` (a select menu) and `form_field` (a text input).
- **Layout:** `section` (a group with an optional colored sidebar), `fields` (key-value pairs in columns) and `divider` (a horizontal line).
- **Media:** `attachments` (an image with an optional link).

That makes ten component types in total. Text, interactive and layout have three each, while media has only `attachments`.